**`disableCommandPluginSources`**

`disableCommandPluginSources` is a Claude Code managed setting that blocks plugins with a `command` source, meaning plugins that install by running a command on the user's machine. Such plugins can't install or update, and they stop loading in terminal sessions. The setting also blocks `headersHelper` commands. Plugins with other source types aren't blocked by it.